Whether an older Claude model counts as retired depends on where the call is sent. A model older than the Claude 4.6 / 4.5 line may still be served, and still accept `temperature`, `top_p` and `top_k`, on a cloud platform that sets its own retirement dates; the two such platforms are Google Cloud Vertex AI and Amazon Bedrock. API version `2026-10-21` is the exception and rejects all three on any model. If the platform has retired the pinned model, choose its successor before judging the sampling setting, because the successor decides if the setting survives.